Coming from Python, a developer at a stage-lighting rental firm is writing her first Go service. She is used to opening a conversation with a role-and-content dictionary, and she isn't sure how her search function will receive Claude's arguments.

In the Go SDK's tool runner (beta), the helper that runs tools when Claude calls them, both sides are typed. The opening user turn goes in the `Messages` field of `BetaMessageNewParams`, a `[]anthropic.BetaMessageParam` slice:

```go
anthropic.BetaMessageNewParams{
	Model:     anthropic.ModelClaudeOpus5_6,
	MaxTokens: 1024,
	Messages: []anthropic.BetaMessageParam{
		anthropic.NewBetaUserMessage(anthropic.NewBetaTextBlock(
			"Which fixtures suit an outdoor stage?",
		)),
	},
}
```

The handler, which is the function behind the tool, receives `ctx context.Context` and a typed input. It reads fields such as `input.Query` directly:

```go
func(ctx context.Context, input SearchDocumentsInput) (anthropic.BetaToolResultBlockParamContentUnion, error) {
	return anthropic.BetaToolResultBlockParamContentUnion{
		OfText: &anthropic.BetaTextBlockParam{
			Text: fmt.Sprintf("Found 3 documents matching: %s", input.Query),
		},
	}, nil
}
```